`items` is the read-only attribute list returned by the `anthropic_workspaces` data source in the Anthropic Terraform provider, with one entry per Workspace. Every entry carries ten attributes, all read-only: `archived_at`, `compartment_id`, `created_at`, `data_residency`, `display_color`, `external_key_id`, `id`, `name`, `tags` and `user_profile_id`. Among them, `data_residency` is a nested set of attributes, `tags` is a Map of String, and the other eight are Strings.